**Where the awkward hour calculations are written down**

Priya keeps the books for a security-guard firm. One guard's shift started at 10 p.m. and ended the next morning, another got a raise on Wednesday, and a third split a day between two jobs. She wants to know where the payroll tooling spells out how such cases are handled.

In the payroll-prep skill of Anthropic's small-business plugin, the place to look is the file `reference/anomaly_rules.md`. It covers the calculation edge cases, which the skill lists as mid-week rate changes, multi-job days and shifts crossing midnight. All three of Priya's cases are on that list.

The same file serves a second purpose. It holds the full anomaly check, which the skill tells Claude to run after totaling hours, surfacing everything that the check finds in the timesheets.